`ai-tool-handoff`, a skill in the corporate-legal plugin of Anthropic's `claude-for-legal` repository, tells Claude to check `## Matter workspaces` in the practice-level `CLAUDE.md`. If `Enabled` is `✗`, the default for in-house users, practice-level context is used and the matter machinery stays invisible. If workspaces are enabled with no active matter, Claude is to ask: "Which matter is this for? Run `/corporate-legal:matter-workspace switch <slug>` or say `practice-level`." It then loads the active matter's `matter.md`, writes outputs to `~/.claude/plugins/config/claude-for-legal/corporate-legal/matters/<matter-slug>/`, and never reads another matter's files unless `Cross-matter context` is `on`.